Month-end has arrived, and Hassan in accounts payable has to compare a list of invoices with the payments recorded in the company's data warehouse. Many of the differences are a few cents, and his manager only wants to see the real gaps.

The listing for Prophecy DataGPT, a Claude plugin from Prophecy, suggests two prompts that match his task. The first is: "Reconcile this month's invoice export against payments in Snowflake and flag mismatches." The second refines the result: "Count anything within $1 as a match, rerun, and share the unmatched list with my AP manager."

Together they show the pattern Prophecy describes for DataGPT. Hassan asks for the analysis in plain language, then states a rule change in plain language, here a $1 tolerance. The same follow-up requests a rerun and asks for the unmatched list to be shared.